Admin permissions on Claude Enterprise custom roles determine which sections a member sees in organization settings. When none of the member's custom roles give access to a particular admin permission, the matching section doesn't appear at all, and only the sections their permissions cover are shown. This behavior concerns members whose role is set to "Custom."